**Q: We'd rather have a consulting firm help us roll out Claude for security than do it alone. Did Anthropic name any, and what do they cover?**

Yes. When it announced the Claude Security public beta, Anthropic named five services partners: Accenture, BCG, Deloitte, Infosys and PwC. Anthropic said these firms are working alongside enterprise security organizations to deploy Claude-integrated security solutions in three areas: vulnerability management, secure code review and incident response programs. They are a separate group from the technology partners in the same announcement, such as CrowdStrike and Wiz, which embed Claude Opus 4.7 into their own security platforms.